After a wind farm operator moved its maintenance tools to a new hostname, a blanket forwarding rule began sending every old address onward, including the addresses where servers describe themselves.

That rule conflicts with workload authorization grants, the JWTs that a self-hosted Claude Managed Agents deployment signs and trades for access tokens. The setup needs two metadata documents, and each must be served with no redirect.

The first comes from the OAuth authorization server, which serves either RFC 8414 metadata or OpenID Connect metadata. The second comes from the MCP server, the tool server that agents call. It serves RFC 9728 metadata at the well-known address. If its `401` answer includes a `resource_metadata` address, it serves the metadata there too.

The team checks each of these addresses and makes it return the document directly instead of forwarding the request.